**Does session housekeeping belong in application code?**

Typically it does not. Paging through Claude Managed Agents sessions, fetching one by ID, updating, archiving or deleting one are operational and inspection tasks, and a terminal is their usual home. The `ant` CLI serves this purpose. To get an overview with each session's ID, title, status and creation time in `jsonl` format, run:

```sh
ant beta:sessions list --transform '{id,title,status,created_at}' --format jsonl
```

With an ID from that output stored in `$SID`, pass `--session-id "$SID"` to `ant beta:sessions retrieve`, `ant beta:sessions archive` (read-only, not reversible) or `ant beta:sessions delete` (permanent).